Less than an hour for integration, and minutes from connecting a first data source to the first environment-specific intelligence: these are the onboarding times in Anthropic's case study of a cybersecurity startup that builds on Claude. A separate figure in the same document cites intelligence within 24 hours of initial integration that points out security posture gaps and cloud spend optimization opportunities. All of these timings describe the Artemis platform.